**Q: Could Anthropic refuse requests for an unmarked end customer even though I route them correctly through our non-EFS workspace?**

It can, if Access Transparency is involved. A customer without Enterprise Frontier Safeguards (EFS) has a user profile that your platform didn't mark as eligible. When Access Transparency is on for the workspace without EFS, or for your whole Claude Platform organization, Anthropic can refuse that customer's requests because the user profile isn't approved.

Check both levels, the workspace and the organization, before any traffic goes out. If either has Access Transparency on, ask your Anthropic account team how to serve these customers before you send their requests. Switching them to the EFS workspace isn't a workaround, since that workspace must never carry traffic for a customer without EFS.